Output from the provisioning step goes straight to `/dev/null` in a script written for a screenplay-feedback service. The service runs Claude on Amazon Bedrock for production companies, and its developer now has nothing to feed into the later setup steps for a new client.

The discarded response held two values that Enterprise Frontier Safeguards (EFS) onboarding depends on. EFS keeps retained prompts and responses in storage the customer controls, and it isolates every end customer in a Bedrock project of their own. This command creates one:

```bash
aws bedrock create-project \
  --name example-co \
  --data-retention mode=aws_review \
  --region us-east-1
```

The script should keep the project's ID (as `PROJECT_ID`) and its ARN from the response. Borrowing another production company's project is no fix for the lost output. A project is never reused for a second end customer, and neither is a user profile, the record that identifies a customer to Anthropic.